# A Pairing Conversation About Prompt Caching on the Claude Messages API

Two engineers were adding prompt caching to a recipe assistant that calls the Claude Messages API over raw HTTP. Every request began with the same long style guide in the system prompt.

"Where does the marker go?" Noor asked.

Teo explained that the marker is called `cache_control` and has two possible positions. "The explicit way is to attach it to the last block of the stable prefix. That prefix is the part of the prompt that doesn't change, which for us is the style guide." He typed:

```json
{"type": "text", "text": "<style guide...>", "cache_control": {"type": "ephemeral"}}
```

"And the second way?"

"Set `"cache_control"` at the top level of the request body. The API then auto-places it on the last cacheable block, so we don't choose the block ourselves."

Noor noted the difference. One option names the block directly, and the other lets the position follow whichever cacheable block comes last. They wanted the marker exactly at the end of the style guide, so they kept the explicit form.

Her next question was about duration. "The product team asked for an hour. Is that a different `type`?"

"No, `type` is still `ephemeral`. A 1-hour TTL, or time to live, comes from adding a `ttl` key." He changed the value:

```json
"cache_control": {"type": "ephemeral", "ttl": "1h"}
```

"How do we confirm it's hitting?"

Teo opened a response and scrolled to `usage`. "Look at `cache_creation_input_tokens` and `cache_read_input_tokens`. Those two fields are the check." Noor added a log line that records both values for each call.